`content_sha256`, `content_size_bytes` and `path` describe a memory version in a Claude Managed Agents memory store on Amazon Bedrock (beta). `content_sha256` is the SHA-256 digest of the content, written as 64 lowercase hex characters, and `content_size_bytes` is the content's size in bytes. Both are `null` when `operation` is `deleted` or the version is redacted. `path` is where the memory was at the time of the write, and it is `null` when redacted.

```json
{
  "content_sha256": "ba7936d94c84d948a2232088f78228f175df6a8353b2d5bc9228eee5794a0024",
  "content_size_bytes": 28,
  "path": "/preferences/formatting.md"
}
```